**The `traceparent` header on Claude SDK requests**

`traceparent` is the header that joins client-side and server-side OpenTelemetry tracing for Claude. The Claude SDK tags every request with it. The Claude API reads the header and parents its own span (a timed step) under the SDK's span. The SDK spans and the API spans therefore land in one trace, next to the spans from your own handlers and database calls. Server-side spans exist on the Claude API only, and both kinds were in beta as of October 13, 2026.